# Decision guide: what to return after a browser action has side effects

Claude's browser use tool (`browser_toolset_20260801`, Messages API) leaves execution to your application. After each successful call, decide what goes in the result's `browser_state` block, which lists all open `tabs` and can add `state_changes` entries for side effects.

**A click spawned a tab that Claude didn't request.** Return a `tool_result` with `"toolset_name": "browser"`, a text acknowledgment such as `Clicked element ref_5.`, and a block with every tab. Set `"active": true` on the tab that your executor left active and name the new tab:

```json
"state_changes": [{ "type": "tab_opened", "tab_id": "tab-2" }]
```

Skipping this forces a `list_tabs` call before Claude can know about the tab.

**Tabs changed during a `screenshot`.** If Claude should get the change on that result, add a short text block next to the image. With only an image and no download event, the API neither renders nor remembers the tab context, and it waits for a later result that has both text and a block.

**A file transfer began, ended or broke.** Choose among three entry types, tied together across results by a `download_id` that you assign, because downloads run asynchronously:

- `download_started`, with `download_id` and the post-redirect `url`, on the call during which it began.
- `download_completed`, on the call running when it finished.
- `download_failed`, with `download_id`, `url` and an optional `error` reason from the browser, for failures and cancellations alike.

**Several calls arrived in one turn.** Put the block on the result of the call during which the change occurred. Successful results for `new_tab`, `switch_tab`, `close_tab` and `list_tabs` each get a block regardless of whether the same state was just reported.